To read administrator activity for Claude Desktop on third-party (3P), which routes inference through a provider the organization configures, turn on the Compliance API and use its Activity Feed. That route is open to organizations managed from the Enterprise Admin Console. For broader monitoring, much of what the Analytics API and Compliance API provide can be achieved by sending data to your own collector with OpenTelemetry export.